**My agents run on a mix of old and new models, from `claude-haiku-4-5-20251001` to `claude-opus-5-6`. Which ones support session budgets?**

Both of those do. Session budgets, the hard spend caps in Claude Managed Agents, are in beta under the beta header `managed-agents-2026-04-01`. The supported models are:

- Fable: `claude-fable-5-2`, `claude-fable-5-1`, `claude-fable-5`
- Mythos: `claude-mythos-5-2`, `claude-mythos-5-1`, `claude-mythos-5`, `claude-mythos-preview`
- Opus: `claude-opus-5-6`, `claude-opus-5-5`, `claude-opus-5`, `claude-opus-4-8`, `claude-opus-4-7`, `claude-opus-4-6`, `claude-opus-4-5-20251101`
- Sonnet: `claude-sonnet-5-6`, `claude-sonnet-5-5`, `claude-sonnet-5`, `claude-sonnet-4-6`
- Haiku: `claude-haiku-5-5`, `claude-haiku-4-5-20251001`

A budget prices tokens at the list price of whichever model served them.